When a request to delete an external key config fails, the error can be of two kinds. It may be one of the general HTTP errors that any Claude API method can return, or it may carry a code listed specifically for Delete External Key (`DELETE /v1/organizations/external_keys/{external_key_id}`). To see such a code, read the response body and look at the value of `error.details.error_code`.